**Why Run as task is missing on a 2026-07-28 connection**

If you connect the MCP Inspector on the modern protocol era (MCP revision 2026-07-28) and look for the **Run as task** control from legacy connections, it is not there. The client does not pick which tool calls become tasks in this era; the server decides for each request. You can tell that it did so by opening the Protocol or Network tab and finding `resultType: "task"` in the response to `tools/call`. That response is a `CreateTaskResult`.